**First ask what sends the request: joining Claude API spans to a Ruby trace**

To have Claude API spans appear in your Ruby application's OpenTelemetry trace, check which client sends the request. If it is the Anthropic Ruby SDK, placement does the work: run the call within a span of your own, for example a `tracer.in_span` block. If it is raw HTTP or some other client, your code adds the active span's trace context to the outgoing headers, using the `TraceContext` propagator's `inject` method.

```ruby
OpenTelemetry::Trace::Propagation::TraceContext.text_map_propagator.inject(headers)
```